An engineering group that is willing to author its agent loop and keep its tools and infrastructure running may want, in return, the greatest say over how its Claude agent is built. Having the loop provided, as the Claude Agent SDK does, or hosted by Anthropic, as Claude Managed Agents does, means keeping less control. The build path that assigns loop writing, tools, and infrastructure to the developer and gives the most control is the Messages API.